A knitting forum's helper fields questions about small yarn makers with unusual names. Its developer, running Claude Fable 5.1 at `low` effort, wrote a homemade rule, "search when unsure," yet the logs show some answers with no search and some searches that never contain the member's spelling.

Anthropic's search nudge for Claude Fable 5.1, placed in the system prompt, is more specific. It applies when a query centers on a name the model does not confidently recognize, or one from a fast-moving area such as AI models and developer tools. Its core sentence sets the procedure:

```text
When a query centers on a name you do not confidently recognize, or recognize from a fast-moving area like AI models and developer tools where the landscape shifts within months, the name itself is the thing to verify: search before answering, and include the name as the user wrote it in at least one query alongside any reformulations.
```

The search comes before the answer. Reworded queries remain allowed, provided that one or more queries carry the name exactly as the member typed it.